**A Claude Code cloud session can't reach a package registry**

When a Claude Code cloud session is blocked from a package registry or another domain, and the organization has the unified HIPAA configuration applied, someone else has to allow the domain. That person needs the domain's name and the environment where the sessions run, because personal and shared environments are handled through different steps. The request goes to an Owner of the organization.